**Changing filters midway through pagination in the Claude Enterprise Admin API**

A script that alters its `status[]` or `actor_ids[]` filter while paging through spend limit increase requests gets a 400 with "page cursor does not match current query parameters". Keep those filters identical on every call that reuses a cursor. If the 400 instead says "page cursor was issued by a different API version; restart pagination", begin again from the first page. Both checks apply to the `page` parameter on `GET /v1/organizations/spend_limit_increase_requests`. The API is a public beta for Enterprise plans with usage credits turned on.